**A test run that is taking longer than expected**

Marcus asked Claude Code to run his integration tests, assuming they would finish in seconds. Two minutes later they are still going, and he does not want to cancel them and start over.

Claude Code lets him move the running command to the background, where it keeps executing while Claude Code answers new prompts. Pressing `Ctrl+B` moves a regular Bash tool invocation to the background. Marcus works inside tmux, the terminal multiplexer, so he has to press `Ctrl+B` twice because of tmux's prefix key.

There is a second route for commands he already knows are slow. He can say so in the prompt, for example "run the integration tests in the background", and Claude Code starts the command that way from the beginning.